**I'd rather pick the model myself than have Claude change it when something gets flagged. Is there a setting for that?**

There is. Automatic model switching is on by default for Claude Sonnet 5.6 and Sonnet 5.5 in the Claude apps and Claude Code, and you can disable it anytime:

1. Open Settings > Capabilities, or Config > MODEL & OUTPUT in Claude Code.
2. Toggle off **Switch models when a message is flagged**.

From then on, a request that would have fallen back to another model pauses the chat. You can edit the message and retry on Sonnet 5.6 or Sonnet 5.5, or manually send the same message to a different model. The Claude API works differently: switching isn't active by default, and fallbacks must be configured.